**Q: My `/eval-builder` results say "Recall 3 of 4 findings caught." One of the reviews did mention the fourth bug, so why is it counted as a miss?**

A single mention isn't enough. In Claude Code's `/eval-builder` (public beta), Recall shows how many of your known bugs `/code-review` caught:

```text
Recall      3 of 4 findings caught
```

Each bug is one finding, and a pull request can contain more than one. A bug counts as caught only when more than half of its pull request's reviews give it a severity of important. With the default of three reviews per pull request, at least two must rate the bug as important. Ask Claude to see which bug was missed and why.